`openshell-policy-advisor` is an agent skill whose SKILL.md file carries the title "OpenShell Policy Advisor". Its description names three situations for using it: an NVIDIA OpenShell sandbox returns `policy_denied`, the sandbox mentions `policy.local`, or it needs a narrow network policy proposal. The front matter reads:

```yaml
---
name: openshell-policy-advisor
description: Use when an OpenShell sandbox returns policy_denied, mentions policy.local, or needs a narrow network policy proposal.
---
```